**Four Misconceptions About Managed Agents Memory Stores**

Memory stores are a public beta feature of Claude Managed Agents, shipped under the `agent-memory-2026-07-22` header. Each belief below leads to a design error.

**"The agent will remember by itself."** By default it will not. What an agent learns in one session is invisible to later sessions. Persistence comes from a memory store, a workspace-scoped collection of small text documents that survives from session to session.

**"One big notes file is simplest."** Each memory is a single text file identified by its `path`, with a ceiling of 100KB. The recommended layout is many small files, such as one for preferences and another for formatting standards.

**"Since it persists, it is a handy place for the service token."** Persistence is the reason to keep tokens out. Memory content comes back verbatim in future contexts, so one written key is replayed into each later session that mounts the store. Never place credentials, API keys or tokens there. Vault `environment_variable` credentials are the feature to use for secrets.

**"Archiving is a pause button."** Archiving can't be reversed, because no unarchive exists. Once a store is archived, new sessions can't attach it, its memories can't be created or updated, and the store's own fields can't be updated. Sessions that already have it attached keep their attachment, yet their new memory writes are rejected. A team that expects to resume writing to a store next quarter should leave it unarchived.